**We use message threads. How do I trigger a summary on one whenever my code wants?**

You can't do it that way. On-demand compaction, the Claude API beta (header `compact-2026-09-04`) in which your application sends the `compaction` parameter and receives a summary block in place of a reply, is not available with message threads.

Threads do have a related option on some platforms. On the Claude API, Claude Platform on AWS, and Claude in Microsoft Foundry, a message thread accepts one form of threshold compaction, which is compaction at a token threshold. If you run threads on one of those three platforms and need the conversation summarized, that form of threshold compaction is the one to use.